**MCP tool calls: is the permission outcome reported for those too, or just for built-ins?**

It is reported for MCP calls as well. Three Claude Managed Agents event types carry a top-level `evaluated_permission` string: `agent.tool_use` for the built-in tools, `agent.mcp_tool_use` for tools from connected MCP servers, and `agent.custom_tool_use` for tools your application runs. The value is `"allow"`, `"ask"` or `"deny"`, and it records how the permission check came out. You get it whichever permission policy governs the tool, so `always_allow` and `always_ask` calls have it just as `auto` calls do. One exception needs handling in your code: some `agent.custom_tool_use` events arrive without the field.